**Q: How do I cite earnings-call remarks and Kensho search results in S&P Global's earnings preview, and where do management quotes go?**

In the Appendix of S&P Global's earnings-preview-beta report template, a transcript claim needs the verbatim excerpt sentence in italics (`excerpt` class), the transcript name (`transcript-ref` class) and its `key_dev_id`. A Kensho result needs the key finding, the search query used and a clickable URL to the original source, which is mandatory for every Kensho-sourced claim:

```html
<a href="[URL]" target="_blank" class="src-url">[Source Title]</a>
```

Management quotes belong in the report body as `<blockquote>` elements woven into the executive thesis narrative. They never go under a separate heading.